**Q: I counted six unsupported features for Claude for Foundation Models. The feature I need isn't one of them, so it's guaranteed to work, correct?**

Not guaranteed. The six named gaps in the beta Swift package are prompt caching controls, stop sequences, batch processing, the Files API, token counting and beta headers, but they are examples and not a complete inventory. The actual rule is broader: any Messages API feature that Apple's Foundation Models provider protocol cannot express is unavailable through the package. So the useful test is whether Apple's protocol has a way to represent your feature. Check the framework surface at https://developer.apple.com/documentation/foundationmodels and the package source at https://github.com/anthropics/ClaudeForFoundationModels. One nuance in that list: caching itself is applied automatically, and only its controls (TTL and breakpoint placement) are missing.